**Labeling console output as reasoning or reply**

With extended thinking active, a Claude API response can contain both the model's reasoning and its reply, and a command-line tool may want a label on each. The TypeScript SDK delivers them as different content blocks, so the tool walks the array and checks each block's type: `"thinking"` for reasoning, `"text"` for the reply. The array is `response.content`:

```typescript
for (const block of response.content) {
  if (block.type === "thinking") {
    console.log("Thinking:", block.thinking);
  } else if (block.type === "text") {
    console.log("Response:", block.text);
  }
}
```